**Troubleshooting: An Update to a Claude API Memory Store Does Not Go Through**

*Symptom.* A call to the beta endpoint `POST /v1/memory_stores/{memory_store_id}`, which updates a memory store (a named container for agent memories), does not succeed.

*Check whether the store is archived.* The `memory_store_id` in the path is the ID of the store to change and looks like `memstore_...`. If that store has been archived, the Claude API answers with HTTP status 400. Shortening the name or trimming metadata will not help in that case, because the archived state is the cause.

*Compare the body with the limits.* Each of the three optional body parameters has constraints:

| Parameter | Constraint |
|---|---|
| `name` | 1 to 255 characters, no control characters |
| `description` | at most 1,024 characters |
| `metadata` keys | 1 to 64 characters each |
| `metadata` values | at most 512 characters each |
| `metadata` pairs | at most 16 once the change is applied |

*Look for an empty string in the wrong field.* An empty `description` is valid and clears the description. An empty `name` is outside the allowed range, since a name needs at least one character. A form that submits blank strings for both fields therefore produces an acceptable `description` and an unacceptable `name`.

*Count the metadata after the change.* The cap of 16 key-value pairs applies to what the store holds once the update is applied, not to the number of keys in the request. A request with two new keys exceeds the cap if the store already has 15 pairs and none are removed.